Hedging on the Claude API means making a second attempt for a task that reaches a deadline, and it suits slow outliers caused by variance. It adds the cost of that second attempt for each task that hits the deadline. Other causes need other fixes, which is why diagnosis comes first. Long work calls for limits and signals, though a stop that fires costs an answer. Stalls call for retry settings, rate-limit headroom and compaction moved off the user's path.